A data pipeline that Noor maintains started pointing at the wrong service, and she suspects an edited environment variable. She would like to see which variable changed and what it held before.

The Claude Compliance API can show that variables were edited, though not which ones. In an `environment_updated` activity from `GET /v1/compliance/activities`, the `environment_variables` entry in `updates` holds key counts only; variable names and values are never recorded.

```json
{
  "type": "environment_variables",
  "previous_num_keys": 6,
  "current_num_keys": 6,
  "num_added_keys": 0,
  "num_removed_keys": 0,
  "num_changed_keys": 1
}
```

`previous_num_keys` and `current_num_keys` are the totals before and after, `num_added_keys` and `num_removed_keys` count additions and removals, and `num_changed_keys` counts variables whose value changed. Here one value was altered while the total stayed at six. Noor can ask the activity's `actor` for the details.